A data scientist's notebook is full of long cell outputs, and he expects that reviewing the raw file will waste a lot of Claude's context on material that has little to do with the writing or the code. The cookbook-audit skill in the anthropics/claude-cookbooks repository avoids reviewing the raw `.ipynb` file. Running its script produces an easier copy:

```
python3 validate_notebook.py <path>
```

The script writes a markdown file to the `tmp/` folder, which saves context compared with the raw notebook. That markdown keeps the code cells but leaves out their outputs, for a cleaner review. The manual review step then reads through this version against the style guide and rubric. Because `tmp/` is gitignored, the review artifacts stay out of his commits.